**We push Claude Desktop settings by MDM and don't use the Enterprise Admin Console. Can we still roll out BigQuery?**

You can. Organizations that run Claude Desktop on third-party inference and manage its configuration through MDM (mobile device management) or a bootstrap server add BigQuery as an entry in `managedMcpServers`. This JSON is the equivalent of the console form:

```json
{
  "name": "BigQuery",
  "transport": "http",
  "url": "https://bigquery.googleapis.com/mcp",
  "oauth": {
    "clientId": "CLIENT_ID.apps.googleusercontent.com",
    "clientSecret": "GOCSPX-YOUR_CLIENT_SECRET",
    "authorizationServer": ["https://accounts.google.com"]
  }
}
```

Replace the two placeholders with the ID and secret of the Desktop-app OAuth client from your Google Cloud project. The `transport` value here is `"http"`, which corresponds to **Streamable HTTP** in the console, and `authorizationServer` is an array.